`anthropic_beta_claude_tag_slack_workspace`, a resource of the Anthropic Terraform provider, has four read-only attributes: `created_at`, `slack`, `sources` and `updated_at`. The `created_at` string is the time the Slack workspace was set up, by whichever route, and it does not change for as long as `id` does not. The `slack` attribute holds Slack's own identifier for the workspace. For each setting, `sources` gives the settings level that its value in `settings` comes from.